A local copy on your worker host can look private, yet the content under `/mnt/memory/` also reaches Anthropic, as do skills. That directory holds the memory stores of Claude Managed Agents (beta). The copy exists because a self-hosted sandbox downloads the stores there and your worker program syncs them, whereas a cloud environment has Anthropic mount them at the same path. Memory stores are limited to cloud environment sessions on Claude Platform on AWS and Claude Models on Google Cloud (Anthropic managed).